**Refusing sessions on repositories with flagged settings**

Runners in a Claude Code self-hosted environment (public beta; Team and Enterprise plans) that use Amazon Bedrock or Google Cloud's Agent Platform should turn away sessions whose repository has committed settings the runner flags. Roll this out in two stages so that sessions aren't refused unexpectedly. Begin with the default mode, `warn`, and resolve everything that appears in its log. After that, start the runners with the refusing mode, `--confine-repo-settings enforce`.